Ingrid writes firmware in a repository that pulls in several submodules. She ran Claude Code in an isolated copy, changed nothing as far as she remembers, and expected the copy to vanish on exit. Instead, she got a question about whether to remove it, with a note about something that could not be checked.

The copy is a git worktree, a separate working directory and branch that Claude created with git. On exit from an interactive session, Claude Code looks for work in it. When it can't verify the worktree's state, because it can't count the changes or can't inspect the submodule checkouts, it prompts you rather than removing the worktree automatically. The prompt names what it couldn't check, so Ingrid knows where to look before she answers.